**To use `ant` with my self-hosted Claude Managed Agents server, I export my usual `sk-ant-...` key and it finds the local stack, right?**

Neither part holds. The `ant` CLI needs two variables, `ANTHROPIC_BASE_URL` and `ANTHROPIC_API_KEY`, and without them it calls the hosted service. The key it needs is your server API key, stored as `CMA_SERVER__API_KEY` in `.env`, rather than your Claude API key. For the Docker Compose stack, run this in a second terminal in the `compose` directory:

```bash
export ANTHROPIC_BASE_URL=http://127.0.0.1:8400
export ANTHROPIC_API_KEY=$(grep '^CMA_SERVER__API_KEY=' .env | cut -d= -f2)
```

Reserve that terminal for `ant` and keep `docker compose` commands in the first one. If your shell doesn't keep variables between commands, set both again in each `ant` command.